**Carta Cap Table: A Plugin in the Claude Marketplace**

Carta Cap Table is a plugin listed in the Claude plugin marketplace, at claude.com/marketplace/plugins/carta-cap-table. Its listing says the plugin is made of two kinds of components, skills and hooks, and that their purpose is querying a company's equity information.

The subjects the listing names come from the vocabulary of private-company ownership:

- **Cap tables.** A capitalization table records who owns a company's equity and how much each holder has.
- **Grants.** These are awards of equity, such as stock options.
- **SAFEs.** A SAFE, or simple agreement for future equity, gives an investor the right to equity at a later point.
- **409A valuations.** These are appraisals of the fair market value of a private company's common stock.
- **Financing rounds.** These are the rounds in which a company raises money from investors.
- **Waterfall scenarios.** A waterfall models how proceeds, for example from a sale, would be divided among holders.

The Carta Cap Table listing describes the plugin twice, in nearly identical words. The first description reads "skills and hooks for querying cap tables, grants, SAFEs, 409A valuations, financing rounds, and more." The second repeats it but puts "waterfall scenarios" where the first has "financing rounds." Since both end with "and more," the listing presents these six subjects as a partial list. The marketplace page also offers a link to view the plugin's source, and it showed an install count of 501.